**New to this one. With the /call Me plugin installed, can I just tell Claude something casual like "ring me" and have it phone me?**

Yes, that is one of the intended uses. The /call Me plugin from the Claude marketplace includes an item named call-me, which calls or texts your actual phone, iPhone or Android, and handles the replies that arrive from the /call-me app. Its description says to use it when the user says things like "call me", "ring me", "phone me if something comes up" or "text my phone".

Those examples cover an immediate call, a conditional call for when something comes up, and a text. The /call-me app is required for the plugin to work.